**Q: I ran `claude purge` on a laptop we're about to hand to another employee. That wipes all the Claude Code data, doesn't it?**

It doesn't. The purge leaves data that can hold session content:

* **Background session folders in `~/.claude/jobs/`**: run `claude rm <id>` for each, using the folder's name as `<id>`. If Claude Code refuses to delete a session, its folder stays.
* **The Claude Desktop data folder and Cowork data**, which you check separately.
* **Other paths**, such as pasted text in `~/.claude/paste-cache/`.

Since you're reassigning the laptop, wipe it; that is how to clear a computer completely, and your device management tool can do it. Removing the developer's seat or account deletes nothing on the machine, and `/logout` doesn't delete session data either.